Compaction and the advisor tool (a beta feature through which the model running a task consults an advisor model) both change where a Claude API response reports tokens. With either one enabled, some tokens show up only in `usage.iterations` and are absent from the top-level `usage` totals. Cost should then be summed over `usage.iterations` instead, with each `advisor_message` entry priced at the rates of the advisor model.